So that a lawyer and a non-lawyer receive different headers on their work product, the Commercial Counsel plugin's config has `## Outputs` updated to make the header depend on role. The same step, taken once Part 0 of the setup interview (user role and connectors) is finished, adds two headings directly below the team description, in this order:

```
## Who we are
## Who's using this
## Available integrations
```

Claude does this under the `cold-start-interview` skill of `commercial-legal`, which Anthropic keeps in the GitHub repository anthropics/claude-for-legal.